Suppose a developer moves an agent to another Claude model, and the remarks that used to appear as text between tool calls disappear. Another developer finds that the interface sits quiet through a long series of calls, and a third wants a step-by-step status line that exposes no reasoning. All three needs point to the same Messages API feature: progress updates, shown by setting `thinking.display` to `"updates"` with the beta `thinking-display-updates-2026-08-18` on a supported model such as `claude-opus-5-5`.